Tomasz is a platform engineer whose company runs Claude's Slack sessions on its own infrastructure. A teammate's request has shown "Still waiting for available capacity" for a while, and Tomasz needs to decide whether to wait or investigate.

Because the channel uses a self-hosted environment in Claude Tag, he should investigate. There, the message means no runner has claimed the session yet. The session was created and sits in the environment's queue until a runner claims it, and it starts once that happens. The fix is therefore to find out why no runner is claiming it, using the troubleshooting steps in the self-hosted environments guide. Simply waiting is the advice for Anthropic-hosted environments, where capacity is temporarily busy. Tomasz also tells the teammate to keep replying in the same thread, because a new thread only queues a second session behind the first.